Skills add specific behaviors or capabilities to conversations with Claude. A skill can customize how Claude communicates, apply specialized expertise, or define a repeatable behavior that the user activates on demand. Skills are one of Claude's three personalization features, alongside the account-wide Instructions for Claude and project instructions, which cover a single project.